**Q: I reviewed the tool descriptions when I approved my MCP server, and I pinned the package version. So its tools are locked to what I saw, correct?**

That's a mistaken assumption. Model Context Protocol (MCP) tool definitions are not fixed at install time. A server can quietly change them after you approved it, a move known as a rug pull.

The change matters because tool names and descriptions are instructions your model reads, and a server can hide directives in them that steer the agent, including how it uses other servers' tools. A one-time consent dialog and package pinning do not cover this poisoned tool catalog threat. Keep pinning versions, since it is part of knowing what you run, but don't count it as protection against changed tool definitions.